**Q: Tools are only for calling real functions, right? I just want JSON in a certain shape and have nothing to execute.**

Tools in the Claude API cover both cases. One use is a workflow in which your application runs client-side tools and functions on the model's behalf. The other is more general: you can define a tool whenever you want the model to produce a particular JSON structure of output. Each tool definition in the `tools` parameter has an `input_schema`, a JSON schema for the `input` that the model produces in a `tool_use` content block. That `input` is the structured JSON you are after. Returning a `tool_result` block to the model afterward is optional.